A freelance web developer got shared browsing working on his laptop without any certificate. He then copied the project to a remote staging server that serves unencrypted pages, and he wants to know whether that setup is supposed to work.

It is not. The Zoom Cobrowse SDK, Zoom's JavaScript library that lets a support agent see a customer's browser activity live, requires HTTPS for secure connections. The `zoom-cobrowse-sdk` skill in the partner-built Zoom plugin states the one exception: plain HTTP works only on loopback or local development hosts. His laptop fell under that exception, and the remote staging server does not, so he needs to serve staging over HTTPS. While he is changing the server, two other network requirements apply: cross-origin requests to `*.zoom.us` must be allowed, and CSP headers must allow Zoom domains.